**"This role is already connected in the bundle" in Claude Tag**

"This role is already connected in the bundle" is a message that can appear while an admin connects an AWS IAM role to Claude Tag from the **Cloud roles** section of the **Federated agent access** page. It means the role already has a connection, and no second one is available. Claude Tag allows each AWS role to be connected in one access bundle only, and the role then applies wherever that bundle applies.